Activity trends and spend tracking are insights within Activity Metrics, the productivity metrics tracking that Claude Code includes. Activity trends monitor daily active users and sessions so that adoption patterns become visible. Spend tracking shows spending both organization-wide and per user, with daily granularity. Anthropic lists these two insights in its guide "Scaling agentic coding across your organization".